An effort sweep, meaning a run of your own evals at several effort levels, should be repeated when an application moves to Claude Sonnet 5.5. Results from Claude Sonnet 5 don't transfer, because the levels were recalibrated and a given level now produces a different amount of thinking. Turns can end up longer or shorter than they were. The sweep matters because effort is the main control over how much Claude Sonnet 5.5 thinks, and quality, latency, and cost follow from that.